To refresh the record of connected tools in Anthropic's `employment-legal` plugin without answering the setup questions again, a user can repeat just one piece of setup: the Part 0 check titled "What's connected?". Its results replace the `## Available integrations` table in the plugin's config CLAUDE.md, and the rest of the interview does not run. This mode is triggered by passing `--check-integrations` to the `cold-start-interview` skill from the claude-for-legal repository.

```
/employment-legal:cold-start-interview --check-integrations
```